Two kinds of request need thinking left on when they go to Claude Haiku 5.5: those that run at effort `xhigh` or `max`, and those that change effort on a per-message basis. In both cases the Claude API returns a 400 if thinking is off. For a request that stays at effort `high` or lower with no per-message change, Claude Haiku 5.5 accepts `thinking: {type: "disabled"}`.